Verifying an AI agent's integrity through remote attestation before granting it access is one of three measures that Anthropic groups under hardware-backed identity with attestation. The other two are keeping agent credentials in hardware security modules (HSMs) or trusted platform modules (TPMs) and running sensitive operations in confidential computing enclaves. In the guide "Zero Trust for AI Agents," these measures form the Advanced tier of agent identity verification.